Claude Mythos 5.2 (`claude-mythos-5-2`), offered only to verified organizations, is available on the Claude API and on Claude Models on Google Cloud (Anthropic managed). Anthropic's docs do not list it for Claude Platform on AWS, and other platforms should be confirmed on the model's docs page. It does not have a rate limit to itself: one combined limit covers Claude Mythos 5.2, Claude Mythos 5.1 and Claude Mythos 5.